Priya supports two hundred developers who use Claude Code, and every few days someone tells her it "hit a weird error." She has been keeping a tally in a spreadsheet and wants real numbers grouped by kind.

Claude Code's OpenTelemetry (OTel) export covers this with the `claude_code.internal_error` event, which is logged whenever Claude Code catches an unexpected internal error. With `CLAUDE_CODE_ENABLE_TELEMETRY=1` and `OTEL_LOGS_EXPORTER=otlp` set, Priya can group these events by two attributes. `error_name` holds the error class, for example `"TypeError"` or `"SyntaxError"`. `error_code` holds a Node.js errno code such as `"ENOENT"`, when the error carries one.

The event never contains the error message or the stack trace, so it gives her counts by kind and nothing more detailed. It isn't emitted on Amazon Bedrock, Google Cloud's Agent Platform or Microsoft Foundry, or when `DISABLE_ERROR_REPORTING` is set.